`model-check`, a pull request review command in anthropics/claude-cookbooks, treats references to retired or deprecated models as must-fix. The category covers models that the model-deprecations page lists as Retired or Deprecated, and the command's examples are any `claude-3-*` ID, `claude-opus-4-0`, `claude-opus-4-1`, `claude-sonnet-4-0` and `claude-sonnet-4-5`. Its stated reason is that requests to such a model "fail now or will after the retirement date".